Readers of a local-history Q&A site sometimes see an answer stop after two good paragraphs because of a refusal. The current fix discards that text and asks a second model afresh, which repeats the server tool work as well.

With fallback credit, a Messages API beta (`fallback-credit-2026-07-01` on both requests), the second model can pick up where the first stopped. The signal is `stop_details.fallback_has_prefill_claim`. If it is `true`, the refused `content` goes at the end of `messages` as a single assistant message, and server tools that already ran aren't run again. In Python, after a refusal:

```python
details = response.stop_details
token = details.fallback_credit_token
if details.fallback_has_prefill_claim:
    blocks = [b for b in response.content if b.type != "tool_use"]
    if blocks and blocks[-1].type == "text":
        blocks[-1] = blocks[-1].model_copy(update={"text": blocks[-1].text.rstrip()})
    messages = [*messages, {"role": "assistant", "content": blocks}]
```

The retry sends these messages with `fallback_credit_token=token` within 5 minutes.